**The `tools` array in `client.messages.create`**

`tools` is the argument to `client.messages.create` that tells Claude which tools are available in a Claude API request. Each entry carries three fields: a `name`, a `description`, and an `input_schema`, which is a JSON schema for the tool's inputs. The Python example below defines a single weather tool with one required string input, `city`:

```python
tools = [
    {
        "name": "get_weather",
        "description": "Get the current weather for a city.",
        "input_schema": {
            "type": "object",
            "properties": {
                "city": {
                    "type": "string",
                    "description": "The city to get weather for",
                }
            },
            "required": ["city"],
        },
    }
]
```